**`chart_03_revenue_by_product_stacked_area.png`**

`chart_03_revenue_by_product_stacked_area.png` is the file written by the revenue-by-product chart in Task 4 of the initiating-coverage skill, from the equity-research plugin in Anthropic's `anthropics/financial-services` repository. The chart is a stacked area drawn with matplotlib's `ax.stackplot` on a 10x6 figure. Its x-axis reads "Year", its y-axis reads "Revenue ($M)", and its title is "Figure 3 - Revenue by Product/Segment (2020-2029E)".

```python
fig, ax = plt.subplots(figsize=(10, 6))

ax.stackplot(years, product_a, product_b, product_c, product_d,
             labels=['Product A', 'Product B', 'Product C', 'Product D'],
             colors=['#1f77b4', '#ff7f0e', '#2ca02c', '#d62728'],
             alpha=0.8)
```